Multi-day trekking itineraries come out of a hiking app whose developer never specified how hard the model should think. After a switch from Claude Sonnet 5.5 to Claude Sonnet 5.6, she wonders whether identical requests are still being treated identically.

They are not, because the default `effort` differs. Effort is the setting that controls how much work the model puts into a request. Claude Sonnet 5.5 runs adaptive thinking by default, at default effort `high`. Claude Sonnet 5.6 lowers the default to `medium`. To request `high` on Claude Sonnet 5.6, she has to set `effort` to `high` explicitly.

Level names also shifted in meaning one version earlier: Claude Sonnet 5.5 recalibrated its effort levels from Claude Sonnet 5. A level she tuned on Claude Sonnet 5 should be tested again on real itineraries before she relies on it with Claude Sonnet 5.5.